`zoomSdk.drawParticipant()` and `zoomSdk.drawImage()` are Layers API methods in the Zoom Apps SDK, shown in the zoom-apps-sdk skill of the partner-built Zoom plugin in Anthropic's knowledge-work-plugins repository. The first positions a participant's video feed, identified by `participantUUID`, and the second adds an overlay image supplied as `imageData`. Both take `x`, `y`, `width`, `height` and `zIndex`.

```javascript
await zoomSdk.drawParticipant({
  participantUUID: 'user-uuid',
  x: 0, y: 0, width: 640, height: 480, zIndex: 1
});

await zoomSdk.drawImage({
  imageData: canvas.toDataURL(),
  x: 0, y: 0, width: 1280, height: 720, zIndex: 0
});
```